**Async tools and custom tool policies in Anthropic Go SDK 2.20.0**

Async tools and Managed Agents custom tool policies were added to the Anthropic Go SDK (anthropic-sdk-go) in version 2.20.0, dated 2026-12-09. The change introduced three names: `status` on tool results, a tool called `wait_20261101`, and `capabilities.async_tools`. Claude Managed Agents received two more in the same release. Sessions and deployments gained `async_tools`, and custom tools gained `permission_policy`.